"Confirm Cleanup + Upgrade Posture" is step 5 of the Meeting SDK Web Client View runbook in the Zoom plugin, which lives in Anthropic's knowledge-work-plugins repository. It tells developers to leave the meeting and release SDK resources cleanly, and to remove listeners and subscriptions during component or app teardown. On the upgrade side, it says to re-check quarterly version enforcement windows before release updates.